When a business owner says "the carrier file," a skill meant for that task should have those words in its trigger text. Generic wording such as "Reconciles commission data." means the skill sits unused while the owner does the work by hand. The place for those words is the frontmatter `description`, which Anthropic's Small Business plugin treats as the sole thing deciding whether a skill fires, ranking it above anything in the body. Its `skill_authoring.md` reference asks that the description pair a concrete, third-person account of the skill's job with the owner's real trigger phrases.